Tasklet grew out of Shortwave, an AI-powered email client that the same team began building in 2022. Shortwave users kept asking, “Can the AI just run automatically?” They wanted the inbox to set off a HubSpot update, a Notion edit or a Slack message without their opening a chat window each time. While building that, the team realized an agent running unattended in the cloud could trigger on anything, including webhooks, schedules, RSS feeds and form submissions, and had no need to live inside an email client.